A new help desk analyst named Tobias is writing an internal FAQ. Employees keep asking what happens to an outside add-on after they submit it to Claude, and he wants to describe the possible outcomes accurately.

What he needs to explain is skill and plugin scanning, a feature of Claude Enterprise plans. When a third-party skill or plugin is uploaded or edited, Claude reads through its contents and looks for signs of malicious behavior. The review ends in one of exactly three results: pass, warn, or fail. Tobias can organize his FAQ around those three words. A pass lets the item install normally, a warn leaves it usable behind a caution banner that the person acknowledges, and a fail blocks it unless someone with the right permission allows it.